**Q: I heard the Compliance API now records when Claude shows up in a Slack channel. True?**

True, on Enterprise plans. The Claude Code 2.1.340 changelog added this for Claude Tag, which is how Claude is used in Slack. The Compliance API gets a record when Claude is first added to or used in a Slack channel, and the record comes with Slack IDs. The changelog states the feature for Enterprise plans, so that is the plan condition to confirm for your organization.